A meeting notes product uses Claude to pull out action items, and grades each output on two metrics, `owner_correct` and `concise`. A teammate looking at the report's chart of scores per data split asks which metric it shows and which number to quote.

In a hillclimb eval report, both answers come from the `summary` object of `state.json`. The number to quote is `summary.test`, the headline result, which the report displays with confidence interval (CI) bars. The metric is named by `summary.headline_metric`, the id of the metric over which the `test`, `val` and `train` scores were computed. The score-by-split chart takes its title from it.

If the scores were computed on ownership accuracy, the state contains:

```json
{ "headline_metric": "owner_correct" }
```

inside `summary`. Putting `concise` there would title the chart after a metric that the scores don't measure.